**Q: My results table for a Claude API speedup has one column: latency. A reviewer called it incomplete. What's missing?**

It needs quality and cost next to the seconds. Under the ground rules of `/claude-api latency-optimize`, the latency workflow in the claude-api skill, all three figures are reported together for every result, so nobody sees a shorter wait without seeing what it did to the answers and to the bill.

One more addition applies whenever a gain depends on paying more. Beside that result, show what the changes that add no cost achieve on their own. Someone reading the table can then tell how much of the improvement comes from extra spend and how much is available without it.